**One of our controls had a deficiency last year. Does the sox-testing skill really bump up the sample for that?**

It does. After setting a sample size from control frequency, the sox-testing skill in the Finance & Accounting plugin (Anthropic's anthropics/knowledge-work-plugins repository) adjusts for three factors, and prior-year results are one of them: controls with prior deficiencies need larger samples. Risk level is another, since higher-risk controls require larger samples. The third is reliance, which is worded more softly: controls that external auditors rely upon "may need larger samples." The first two factors are stated as needs, while reliance is a possibility to consider.